**Why does hillclimb bother with paired statistics when each variant's `SplitScore` already has a confidence interval?**

The paired version can detect differences that the separate intervals hide. In the hillclimb state schema (v2), a `SplitScore` is a score with optional `ci_lo` and `ci_hi` bounds. Comparing two of those intervals is an unpaired comparison, so the variation from one eval case to another stays in both of them.

A `PairedDelta` subtracts the reference's mean from the variant's mean case by case and builds its interval over those differences. Between-case variance cancels in the subtraction, which makes the paired comparison more powerful. Two variants' unpaired intervals can overlap while the paired delta is clearly non-zero. The report renderer uses the paired delta's `significant` flag to gate cell heat-tinting, and within-noise cells stay neutral.